**I work for a California county. Isn't the state's Claude contract only for state departments?**

It covers local governments too. California state entities and local governments, including cities and counties, can buy Claude through the Statewide IT Shared Services (SITeS) program run by the California Department of Technology (CDT). Purchases are made under agreement STP-GENAI-26-ANTHROPIC, with the applicable discounts. CDT administers the contract and owns eligibility determinations, so the decision on whether your particular organization qualifies belongs to CDT. Anthropic's public sector team helps buyers right-size an order and answers product questions, and the order itself goes to CDT on Std. Form 20A.